Where does the cap on loop rounds go? A developer building a construction scheduling assistant in Go placed `MaxIterations` next to `MaxTokens`, and the code will not compile.

The Anthropic Go SDK's beta tool runner, which handles Claude's tool use loop, splits its settings across two levels. Request fields such as `Model`, `MaxTokens` and `Messages` go inside `BetaMessageNewParams`. `MaxIterations` is set on `BetaToolRunnerParams` itself:

```go
runner := client.Beta.Messages.NewToolRunner(
    []anthropic.BetaTool{weatherTool},
    anthropic.BetaToolRunnerParams{
        BetaMessageNewParams: anthropic.BetaMessageNewParams{
            Model:     "claude-opus-5-6",
            MaxTokens: 16000,
            Messages: []anthropic.BetaMessageParam{
                anthropic.NewBetaUserMessage(anthropic.NewBetaTextBlock("Is it dry enough in Denver to pour concrete?")),
            },
        },
        MaxIterations: 5,
    },
)
```

Here `weatherTool` is a tool created earlier with `toolrunner.NewBetaToolFromJSONSchema`. The tools are the first argument, a `[]anthropic.BetaTool`, and the parameters are the second. The constructor is reached through `client.Beta.Messages`.